Deciding whether to run your own tools or simply re-send a Claude API response comes down to one field. A response that leaves a call to one of your client tools open cannot be a `pause_turn` response, so re-sending it alone is the wrong move. Execute the client tools, return the response in the conversation, and add a user message holding one `tool_result` for each client `tool_use` block. The `stop_reason` on every response of this kind is `tool_use`.